Can an admin working from an unlisted address still undo a bad write to a Claude organization's IP allowlist? With the allowlist on, that depends on one setting. Either the settings page opens only from listed addresses (`listed_addresses_only`), or it opens from anywhere if the organization has the page (`any_address`, worth testing from outside the list first). Sending a corrected list from a still-listed address with a write credential is the alternative, and Anthropic support is the last resort. The beta Admin API reports the setting as `enforcement.admin_access.type`.